**Restricting which models developers use in Claude Code**

An organization that wants to limit model choice in Claude Code can't do so by naming a model in managed settings. Developers override a managed `model` value through `/model`, `--model` or `ANTHROPIC_MODEL`, and they override a managed `fallbackModel` value with `--fallback-model`. The limits come from separate managed keys. For the fallback model, use `availableModels` or `deniedModels`. For the main model, one option is `deniedModels`. The other is `availableModels`, paired with `enforceAvailableModels` to reach the Default option in the model picker.